A cartography shop turns drone photos into maps, and its Go backend lets Claude call the stitching pipeline. The developer has redesigned the stitching step to be asynchronous and goes looking for a way to register it beside the other tools in the SDK's automatic loop.

That registration doesn't exist. The tool runner in the Anthropic Go SDK (`BetaToolRunner`, a beta helper that runs the tool-calling conversation for you) has no support for async tools on the Claude API. Any integration that includes them has to drive the conversation with a manual loop.

Copying the standard manual loop is the second trap. The ordinary version, which defines `ToolParam` tools, checks `StopReason`, executes calls and returns `tool_result` blocks, is the wrong template here. Async tools have a dedicated pattern of their own, and the stitching loop should be built on that one.